**Does Research mode in Claude work with usage credits? Anything to watch out for?**

Yes, it does. On Claude's Pro, Max, and Ultra plans, usage credits are the pay-as-you-go balance that takes over after included usage runs out, and in Research mode they apply once you exceed your plan's included limits. The thing to watch is consumption speed. A Research session involves multiple searches and comprehensive analysis, so it may use tokens more quickly. Since usage on credits is billed at standard API rates, keep that in mind when you start a Research session after passing a limit.